**The hillclimb plan wants an "approach paragraph". What would a decent one say?**

*Never written one. An example would help.*

It is a few sentences on how the eval improvement loop for your Claude-powered app will run, approved before any edits. One example approach for `/claude-api hillclimb` goes like this. Each round, a fresh analyzer reads the train traces, meaning the full transcripts of the cases set aside for iterating, and proposes one change. That change is applied, the full eval set is rerun, and a status table is posted. The paragraph also states a cap, such as "Running 8 rounds max." Eight is only the example's number; how many rounds to run is your call.